# Decision guide: can your Amazon Bedrock calls move to Claude API version 2026-10-21?

On Amazon Bedrock, API version `2026-10-21` is offered only for Claude 4.7 and later models. The model that your code calls decides whether you can upgrade now.

**Do you call a model numbered 4.6 or lower on Bedrock?** Those calls must remain on the API version they use today. How you hold them there depends on your client:

- *You use an Anthropic SDK.* Stay on your current SDK version. An SDK sends requests with the API version that was current when its major version came out, so upgrading the library also changes the API version. A Python service in this position should not yet move to `anthropic` 2.0.0, the first release of that package on `2026-10-21`.
- *You set the API version yourself.* Continue sending the value you send now.

**Do you want those calls on `2026-10-21` anyway?** Change the model first. Switch the calls to a Claude 4.7 or later model, and move them to the new API version afterward.

**Are all your Bedrock calls already on Claude 4.7 or later?** The restriction does not apply, so install the first SDK version that uses `2026-10-21`. For Python, that is `anthropic` 2.0.0. For Java, it is `com.anthropic:anthropic-java` 3.0.0.

**Is the project in Java?** Include the companion artifacts in the same upgrade. Version 3.0.0 of `anthropic-java-bedrock` goes with `anthropic-java` 3.0.0, which matters directly to a Bedrock project. The same pairing holds for `anthropic-java-vertex`, `anthropic-java-aws`, `anthropic-java-foundry`, `anthropic-java-google-cloud`, and `anthropic-java-mcp`; any that you depend on should also go to 3.0.0.